# On-call runbook: an alert on Claude output drift

Use this runbook when monitoring of a Claude API integration reports that responses differ from their usual pattern and nobody has deployed a prompt or code change.

**Step 1: read the model string that the service sends.** The next step depends on whether it is a model ID or an alias.

**Step 2: rule out an alias.** The Claude API accepts short convenience aliases for the Claude 4.5 models, such as `claude-haiku-4-5`. An alias resolves to the most recent dated snapshot of its minor version. Anthropic's guarantee that the underlying model stays constant for an ID's lifetime does not extend to aliases. If the service sends one, replace it with a dated ID such as `claude-haiku-4-5-20251001` so that the guarantee applies.

**Step 3: do not suspect an automatic upgrade of a dateless ID.** A 4.6-generation or later ID such as `claude-sonnet-4-6` does not begin routing to a newer or stronger model. Anthropic ships updated versions under new IDs and leaves the weights and configuration of existing IDs untouched.

**Step 4: consider the serving infrastructure.** This term covers the components around the model, including the request router, the safety classifiers and the sampling logic. They can change over time while the weights for an ID stay fixed, and occasionally an update yields minor differences in observable behavior.

**Step 5: record the probable cause.** When a true model ID, dated or dateless, was stable before and now behaves unexpectedly, write down an infrastructure update as the most likely explanation. Changed weights are not a candidate, since they are fixed for that ID.